# Troubleshooting a custom Claude Code status line: rows, colors and cost

These entries cover scripts for the Claude Code status line, the bar that shows what your script prints after reading JSON session data from stdin.

**Everything appears on one row.** Rows correspond to output statements. Split the text across two `echo` calls in Bash, two `print` calls in Python, or two `console.log` calls in Node.js.

**Escape sequences print as literal text in Bash.** Colors are ANSI escape codes, and Anthropic's multi-line Bash example prints them with `echo -e` so that the backslash sequences are interpreted:

```bash
GREEN='\033[32m'; RESET='\033[0m'
echo -e "${GREEN}ok${RESET}"
```

In Node.js, write the codes with the `\x1b` prefix, such as `\x1b[32m`.

**A color is wrong or runs on too long.** Check the codes: `\033[36m` is cyan, `\033[32m` is green, `\033[33m` is yellow and `\033[31m` is red. End each colored segment with `\033[0m`, which resets to the default.

**The context bar never turns red.** The example picks a color from `context_window.used_percentage`. Usage below 70% is green, 70-89% is yellow, and 90% or higher is red. Test the highest threshold first, because a check for 70 placed ahead of the check for 90 would also catch every value above 90:

```bash
PCT=$(echo "$input" | jq -r '.context_window.used_percentage // 0' | cut -d. -f1)
if [ "$PCT" -ge 90 ]; then BAR_COLOR="$RED"
elif [ "$PCT" -ge 70 ]; then BAR_COLOR="$YELLOW"
else BAR_COLOR="$GREEN"; fi
```

Here `input` holds stdin, captured earlier with `input=$(cat)`.

**The cost figure is being read as an exact amount.** `cost.total_cost_usd` is an estimate of the session's cost, expressed in US dollars. The value needs currency formatting but no unit conversion.